**Code review: C# service setup for Claude on Amazon Bedrock**

A pull request adds setup steps for a C# service that calls Claude models numbered 4.6 or lower on Amazon Bedrock's `bedrock-runtime` endpoint and also lists the models available on Bedrock. The project already references the `Anthropic` package. The only command submitted is:

```bash
dotnet add package Anthropic.Bedrock
```

**Comment 1: no version is pinned.** For these models the SDK should stay on the version already in use, or on the last major version before API version `2026-10-21`, which they don't support on Bedrock. Pin it at the point of installation so a later install doesn't upgrade it:

```bash
dotnet add package Anthropic.Bedrock --version 0.14.1
```

**Comment 2: the companion package needs a ceiling.** Since the project references `Anthropic` too, that package must be kept below version 13.

**Comment 3: the region must come from the environment.** `Anthropic.Bedrock` 0.14.1 can't use the region in the AWS configuration file, so the steps should say to set the `AWS_REGION` environment variable.

**Comment 4: a package is missing for model listing.** That feature relies on AWS's Bedrock client, installed separately:

```bash
dotnet add package AWSSDK.Bedrock
```

**Comment 5: state the prerequisites.** New developers need an AWS account with programmatic access and AWS CLI `2.13.23` or later. They set credentials with the AWS configure command, or look them up under **Command line or programmatic access** in the AWS dashboard. Add this check as the last prerequisite step:

```bash
aws sts get-caller-identity
```